**Does `header: false` drop the auth header from outgoing requests?**

*I set a Claude Managed Agents environment-variable credential to body-only. My HTTP wrapper still puts the variable in a header, and I assumed that gets cleaned out.*

Nothing gets cleaned out. In the sandbox, the variable is an opaque placeholder that is replaced at egress only in the locations enabled by `injection_location`. With this setting:

```json
{"header": false, "body": true}
```

a placeholder in a header is neither substituted nor stripped. The third party receives that literal opaque string in the header. The same holds for the body when `body` is disabled. Either stop the wrapper from putting the variable there or enable that location on the credential.